# Choosing an approval mode for Claude Console join requests

An Admin who enables organization discovery in the Claude Console also decides how join requests are handled. Organization discovery is the feature that offers people the option to join their company's Console organization when they sign up with a matching business email address. It applies to organization accounts that don't have single sign-on (SSO) enabled.

The setting is named **New member approval**. It sits under **User provisioning** on the Security page, the same page that lists the organization's domains at the top with their **Discoverable** toggles.

| | Approve automatically | Require admin approval |
|---|---|---|
| When the person is added | Immediately, when they ask to join | Only after an admin approves |
| Admin work per request | None | Each request is reviewed individually |
| What the requester has at first | The workspaces and resources their role permits | The option to continue with a personal account |

**Choose "Approve automatically"** when anyone signing up with an address on a discoverable domain should become a member without waiting. Access begins right away and is bounded by the person's role.

**Choose "Require admin approval"** when an admin should look at every request before membership starts. The request is sent to the admin for review, and the person remains outside the organization until an admin approves it. During the wait, the requester can choose to carry on with a personal account until the request is approved or denied.